So that an install you're keeping retains its own files, start the next Helm install of a Claude Enterprise MCP tunnel from a fresh directory. What you write there should match the first install wherever the tunnel itself is described: the same ID (which begins with `tnl_`), the same domain, and the same routes to your MCP servers. Those three are `tunnel.id`, `tunnel.domain`, and `gateway.config.routes` in the new `values.yaml`.